For zooms, layouts, blurs, highlights, overlays and sound effects in a Tella video, Claude has the tools `add_zoom`, `add_layout`, `add_blur`, `add_highlight`, `add_overlay`, `add_text_overlay` and `add_sound_effect`. Cutting, deleting, cropping and applying edits correspond to `cut_clip`, `cut_clip_by_transcript`, `delete_clip`, `auto_crop` and `apply_video_edits`. Each of these editing tools comes from the Tella connector, the Claude marketplace integration for the Tella video recording tool.